**Pull request description: add a durable call ledger to the invoicing client**

*Context.* Our new Python client serves custom tools (tools that our code runs) for Claude Managed Agents sessions created with async tools. We started from the sample "Reference: Custom Tool Loop" in the Python and TypeScript READMEs. It works with async tools, but it records nothing about the calls that it has handled. That is enough only for tools that are safe to repeat, and `issue_invoice` is not.

*Why repeats can happen.* Several idle events can list the same call, even one that is already started. The client also reconnects: a stream can drop, and during one long call the server can end it with no error after several minutes without an event. We now reconnect until the turn is over and read the session's history for missed events.

*Change.* The ledger makes two writes per call, to storage that outlives the client process. `ledger` and `run_custom_tool` are our own code.

```python
def run_once(call) -> None:
    if ledger.has(call.id):
        return
    ledger.record_start(call.id)  # the event ID, before the tool starts
    text = run_custom_tool(call) or "(no output)"
    ledger.record_result(call.id, text)  # the result, before it is sent
    client.with_options(max_retries=100).beta.sessions.events.send(
        session.id,
        events=[{
            "type": "user.custom_tool_result",
            "custom_tool_use_id": call.id,
            "content": [{"type": "text", "text": text}],
            "is_error": False,
        }],
    )
```

*For reviewers.* Check the order of the writes: ID before start, result before send. An in-memory set was rejected because a restart empties it. The excerpt omits error handling and permission checks.